`TranscriptionManager` is an example class in the Zoom plugin's transcription guide for the Zoom Video SDK for Web. It keeps interim captions in a Map named `interimMap`, keyed by `${userId}-${source}`, and each new interim result overwrites the entry for its key. When a `caption-message` payload has `done` true, the class deletes that key and pushes the text onto `transcriptions`, its list of final results. The `onTranscriptionUpdate` callback then receives the final transcriptions followed by the current interim ones.

```javascript
handleCaptionMessage(payload) {
  const { userId, displayName, text, done, source, timestamp } = payload;
  const key = `${userId}-${source}`;

  if (done) {
    this.interimMap.delete(key);
    this.transcriptions.push({
      userId, displayName, text, source, timestamp, isFinal: true,
    });
  } else {
    this.interimMap.set(key, {
      userId, displayName, text, source, timestamp, isFinal: false,
    });
  }

  if (this.onTranscriptionUpdate) {
    this.onTranscriptionUpdate(this.getAllTranscriptions());
  }
}
```